**Who adds a test server on Team and Enterprise plans**

A developer in a Claude Team or Enterprise organization may be unable to add an MCP server by URL for testing. On those two plans the job belongs to an Owner, who adds the custom connector for the organization, and the developer needs to ask one. The process starts at https://claude.ai/customize/connectors, which is Claude's Connectors directory.